`imagePullSecrets` lists the pull Secret for a Claude Enterprise MCP tunnel Helm deployment that uses images you built for a forward proxy, and that Secret has to exist before you deploy. The images themselves are set in `values.yaml` under the existing `gateway` and `tunnel` keys:

```yaml
gateway:
  image:              # tunnel-gateway
    repository: <your-repository>
    digest: <your-digest>
tunnel:
  client:
    image:            # tunnel-client
      repository: <your-repository>
      digest: <your-digest>
```

After rendering the chart, confirm that your digests appear on the images.